How can a Claude eval keep a clipped answer visible without letting it drag down the average as an incorrect one? The row has to say what happened. The attempt did yield output, so it stays among the results, where it is counted and displayed, yet the scoring must be able to tell that the text ended at the `max_tokens` limit. Two fields supply that information: each output-bearing row records its `stop_reason`, and a row that reached the limit additionally carries `status: truncated`.